A true claim backed by a nonexistent reference was among the findings when the inventory for migrating toml 0.10.2 from Python to TypeScript was audited. One row stated correctly that the rulebook was silent on the point, but the rulebook row it cited did not exist. That row was `encoder.py:302`, and the finding is recorded in the skeptic round 1 notes, `examples/run1-toml/audit-notes.md`, in Anthropic's code-migration-kit-with-claude-code repository.